Thinking carries stable status on seven platforms: the Claude API, Amazon Bedrock, Amazon Bedrock (bedrock-runtime), Claude Platform on AWS, Claude Models on Google Cloud (Anthropic managed), Claude Models on Google Cloud (Google managed), and Microsoft Foundry. The feature lets Claude reason through a problem before it gives its answer, and its status is the same on each of these.